Tomás has inherited a reporting job at a logistics company that lists the heaviest Claude users. The job stopped producing output, and he wants to test the underlying call from a terminal with nothing else in the way.

The job uses the Claude API's Get Per-User Token Usage endpoint, a legacy report for organizations on a Claude Enterprise plan. A minimal request looks like this:

```bash
curl -G https://api.anthropic.com/v1/organizations/analytics/user_usage_report \
    -H 'anthropic-version: 2026-10-21' \
    -H "Authorization: Bearer $ANTHROPIC_API_KEY" \
    -d 'starting_at=2026-09-01T00:00:00Z'
```

The key stored in `ANTHROPIC_API_KEY` must have the `read:analytics` scope. The one query parameter, `starting_at`, is the inclusive start of the date range. A 200 response returns usage rows per user in a `data` array. If Tomás later replaces the job with a new integration, that one should call `GET /v1/organizations/analytics/usage` in the Usage and Cost Analytics API.